An engineering director is preparing a slide for her board. She wants published numbers from a company that gave AI coding help to its staff, and she especially wants evidence on whether developers get pulled away from their work less often.

Anthropic's customer case study on Gumroad, filed under Claude Platform, supplies three headline results. Gumroad, an e-commerce platform for digital creators, saw a 300% increase in new features shipped to production. Feature deployment became 4x faster. The third result has no number attached: a significant reduction in context switching, meaning engineers moving off their own work to answer customer support tickets.

On her slide she should attribute all three to Anthropic's Gumroad case study and leave the context-switching result as "significant" rather than giving it a percentage.